**My grader returns a number plus a few sentences of reasoning on every repetition. Which hillclimb metric type keeps the reasoning?**

Use `kind: "judge"`. The `hillclimb/v2` `state.json` behind a hillclimb eval report offers three metric kinds: `"binary"`, `"float"` and `"judge"`. A judge metric is a float score that also carries an `explanation` per rep, meaning each repeated run of an example has its own.

```json
{ "id": "clarity", "label": "Clarity", "kind": "judge" }
```

This entry omits `scale`, the upper bound of the raw score range, so the default of 10 applies, the same default that float metrics get. If your grader tops out at another value, such as 5 or 100, set `scale` to that value yourself.